A student wants to try "find me similar records" on a weekend but has no key for any embedding provider, and assumes that a similarity query always begins by sending text out to be converted into a vector.

That step is unnecessary when the thing being compared is already stored with its vector. The Claude Cookbook's MongoDB Atlas example for Claude Managed Agents ships seed data with precomputed embeddings. It fetches a pending case and reuses that document's stored `embedding` as the query vector, so no embedding API call is made. In Python, with `coll` as the transactions collection and `build_vector_pipeline` as the example's builder for the `$vectorSearch` stage:

```python
query_doc = coll.find_one({"transaction_id": "txn-review-struct"})
hits = list(coll.aggregate(build_vector_pipeline(query_doc["embedding"], limit=3)))
```

The three hits are the decided cases nearest to the pending one.